# Design note: Claude Code edit approvals across git worktrees

**Goal.** Pre-approve Claude Code edits to the project's top-level `src/` directory in the main checkout and in every worktree, without approving nested copies such as `vendor/pkg/src/lib.js`.

**Decision.** Put this allow rule in local settings, `.claude/settings.local.json`:

```json
{
  "permissions": {
    "allow": [
      "Edit(/src/**)"
    ]
  }
}
```

**Why it works in worktrees.** Local settings rules are anchored at the session's primary working directory. The repository root, where Claude Code stores the file, is not the anchor. The two coincide for a session started at the root. In a worktree session the same shared rule selects that worktree's own `src/`.

**Where else the rule could live.** A `/path` pattern moves with its settings source. Project settings (`.claude/settings.json`), CLI flags and session rules would also give `<primary working directory>/src`. User settings (`~/.claude/settings.json`) would give `~/.claude/src`, and a file passed with `--settings <file>` would give `src` under that file's directory, so neither was chosen. Anyone adding the rule through `/permissions` gets the anchor of the file they save to.

**Patterns considered.**

- `Edit(src/**)` was rejected because its depth changes with the rule type. As an allow rule it is limited to `<cwd>/src` and its files. Moved to a deny or ask rule, it would also match any nested `src` under the current directory, including the vendored one.
- `Edit(**/src/**)` was rejected as too wide. It matches at any depth, which suits only a case where the directory name should be allowed everywhere.
- `Edit(/src/**)` matches only at its anchor in allow, ask and deny rules alike, as does a shape like `Edit(src/components/**)`.